Write-only credentials are left out when Managed Agents echoes a configured session resource, while the rest of the input is repeated back. Such a resource may be a memory store (`BetaManagedAgentsMemoryStoreResourceConfig`), a file (`BetaManagedAgentsFileResourceConfig`) or a GitHub repository (`BetaManagedAgentsGitHubRepositoryResourceConfig`). Within the beta Deployments API of the Claude API, the union of those three is named `BetaManagedAgentsSessionResourceConfig`.